**Briefing: What Task 5 of the Initiating-Coverage Skill Delivers**

**Context.** The initiating-coverage skill belongs to the equity-research plugin in Anthropic's anthropics/financial-services GitHub repository. Task 5, Report Assembly, draws together the work of Tasks 1-4 into the final initiation report, the document that opens research coverage of a company.

**Files.** The primary deliverable is a Word document, and the Task 2 Excel model accompanies it as the supporting deliverable. Both are to be packaged together for final delivery.

```
[Company]_Initiation_Report_[Date].docx
[Company]_Financial_Model_[Date].xlsx
```

The sample filename given for the report is `Tesla_Initiation_Report_2024-10-27.docx`.

**Size.** The success criteria call for 30-50 pages, with 30 as the minimum, and 10,000-15,000 words, with 10,000 as the minimum. The report embeds 25-35 charts and includes 12-20 tables. It is written in DOCX format, and no markdown syntax may be visible.

**Quality target.** The Task 5 reference asks for output that is comprehensive, professional, actionable and publication-ready, and it benchmarks the work against institutional equity research from JPMorgan, Goldman Sachs and Morgan Stanley. A client who reads it should understand the company, the valuation and the risks.

**Main risk.** According to the reference, the most common mistake is taking shortcuts because of the report's length. It says many reports fail by leaving placeholders such as "details would be included here" or "see model for data" where content belongs. Claude is told to write every section in full, extract every table, embed every chart and use whatever tokens are needed.